Searching a library of request for proposal (RFP) content, checking the live status of a project, and drafting with approved answers are three jobs that one connector offers to handle inside Claude. These are the uses that the Claude marketplace listing gives as its summary of the AutoRFP.ai connector, which is available to people who hold an AutoRFP.ai account.